A learning component, in the Learning Commons Knowledge Graph, is one of the granular learning targets that make up a standard. A component can carry constraints, and the k12-check-for-understanding skill (GitHub repository anthropics/k12-teacher-skills) makes any such constraints binding on item design. The skill names number ranges, denominator sets, operation types and representational forms as kinds of constraint that the check's items must respect.